**Microsoft Edge policies that affect plugin connector sign-in**

Gareth manages browsers for an insurance broker where everyone uses Microsoft Edge. Since his team tightened browser policy, staff can't finish signing in to a plugin's connector in Claude Desktop on 3P (third-party), and the attempts end in a timeout.

Sign-in to a plugin's remote MCP server times out when the `claude://` link doesn't reach Claude Desktop within five minutes. Two Edge policies bear on that link:

* A `URLBlocklist` entry such as `claude://*` blocks the link.
* An `AutoLaunchProtocolsFromOrigins` entry with the protocol `claude` and the authorization server's origin opens the link without asking the user.

Gareth looks for a blocking entry like `claude://*` and removes it. To spare staff the browser's prompt, he adds the auto-launch entry, using the origin of the authorization server that handles the connector's sign-in.